**`mcp_tool_use`: four fields that describe a remote call**

An `mcp_tool_use` block records one call that Claude makes to a Model Context Protocol (MCP) tool through the MCP connector, a beta Messages API feature for reaching remote MCP servers. Besides `type`, the block has an `id` that identifies the call, the tool's `name`, the `server_name` of the MCP server that hosts it, and an `input` object with the arguments.

```json
{
  "type": "mcp_tool_use",
  "id": "mcptoolu_014Q35RayjACSWkSj4X2yov1",
  "name": "echo",
  "server_name": "example-mcp",
  "input": { "param1": "value1", "param2": "value2" }
}
```